Tomasz, a freelance developer, has inherited a half-finished Zoom chat assistant and is writing its configuration file. He needs to know which Zoom values the bot expects before he asks his client for them.

In the Zoom plugin for Claude (part of the anthropics/knowledge-work-plugins repository on GitHub), the use case for an LLM-powered Team Chat bot lists five Team Chat environment variables. They are taken from zoom-team-chat, the plugin's primary skill for chatbot functionality:

```bash
# Team Chat (from zoom-team-chat skill)
ZOOM_CLIENT_ID=
ZOOM_CLIENT_SECRET=
ZOOM_BOT_JID=
ZOOM_VERIFICATION_TOKEN=
ZOOM_ACCOUNT_ID=
```

The template leaves each one blank, so Tomasz fills in `ZOOM_CLIENT_ID`, `ZOOM_CLIENT_SECRET`, `ZOOM_BOT_JID`, `ZOOM_VERIFICATION_TOKEN` and `ZOOM_ACCOUNT_ID` with the client's values. The language model key and the server port are separate entries in the same list.